**Q: `sendCommand()` returns error 2 from my worker thread. Zoom Video SDK, Linux. Why?**

Error code 2 is `ZoomVideoSDKErrors_Internal_Error`, and the worker thread is the likely cause. The Linux command channel guide in the partner-built Zoom plugin (in Anthropic's knowledge-work-plugins repository) says that all SDK calls must be made from the GLib main thread, the one that runs the GLib main loop. Calling an SDK method from a `std::thread` or any other background thread returns that error.

The rule isn't limited to sending. It explicitly covers `getCmdChannel()` as well as `sendCommand()`, so fetching the channel from the worker is also off limits. The fix the guide gives is to schedule the SDK call from the background thread with `g_idle_add()`, which queues the work onto the GLib main loop.